A support operations lead is learning how to score a model's answers automatically. She cares about only one piece of each reply, and she wonders how a test can look at that piece alone.

The classification evaluation in Anthropic's claude-cookbooks repository handles this with a transform function. It is a Python function that extracts from the LLM response the specific output to be tested, so the checks apply to that output.

The transform is defined in the `defaultTest` section of `promptfooconfig.yaml`, the file that orchestrates the evaluation through the Promptfoo tool. Transform is one of the sections that file defines, alongside prompts, providers, tests and output. To see which part of each response gets tested, the lead opens `promptfooconfig.yaml`, finds `defaultTest`, and reads the Python function defined there as the transform.